Making brand guidelines available in later sessions is the reason Tribe AI's Brand Voice plugin for Claude Cowork stores them locally once they are generated. With the file at `.claude/brand-voice-guidelines.md` inside the user's working folder, the plugin's `/brand-voice:enforce-voice` command can locate the guidelines automatically in a future session. The command that produces and saves them is `/brand-voice:generate-guidelines`.